Several tasks in Claude Code's VS Code extension got a typed command in release 2.1.280. Copying or saving the conversation as plain text uses `/export`. Checking version, account, model and server details for the session uses `/status`. The sandbox mode, unsandboxed fallback and excluded commands sit behind `/sandbox`. A skill's source, token estimate and on/off state appear in the Slash commands dialog, reached with `/skills`. Entering plan mode, sending a first planning prompt or viewing the session's plan goes through `/plan`. The Claude in Chrome dialog opens with `/chrome`.